The `vN/` directory layout is where the `/claude-api hillclimb` loop records each round of improving a Claude app against an eval, with one directory per variant holding files such as `results.jsonl` and `summary.json`. Every number that will be reported has to land in this layout. The rule covers privately authored held-out cases as well, together with their raw results. A run log can never be the only place where a reported figure exists.